`futures.wait` with `return_when=futures.FIRST_COMPLETED` pauses a Python loop until one background call finishes or the timeout passes. With async tools on the Claude Messages API, each finished call then gets a second `tool_result` that reuses the `tool_use_id` of its earlier running result. A success carries the output and no `status`. A failure carries the error text and `"status": "failed"`. The loop collects every call that is done.

```python
# running: futures by tool_use id
futures.wait(running.values(), timeout=seconds, return_when=futures.FIRST_COMPLETED)
results = []
for tool_use_id, future in list(running.items()):
    if future.done():
        del running[tool_use_id]
        error = future.exception()
        if error is None:
            results.append({"type": "tool_result", "tool_use_id": tool_use_id, "content": future.result()})
        else:
            results.append({"type": "tool_result", "tool_use_id": tool_use_id, "content": str(error), "status": "failed"})
```